The IT lead at an architecture firm ran a Terraform teardown on two Claude Tag resources and got results that seemed inconsistent. The Slack workspace still shows its custom instructions and model, while a Bundle that had been attached is now gone from its channel.

Both outcomes are correct for Claude Tag's Terraform provider resources (beta, Claude Enterprise organizations only), since each type treats destruction differently:

| Destroyed resource | Result |
| --- | --- |
| `anthropic_beta_claude_tag_slack_workspace` | Terraform stops managing the workspace, which keeps its settings |
| `anthropic_beta_claude_tag_bundle_target` | The Bundle is detached |

A Bundle target is the resource that attaches a Bundle to a channel or workspace, so destroying it undoes that attachment. To keep an attachment while dropping it from Terraform, use a `removed` block. To leave a workspace with cleared settings, apply `settings = {}` before destroying its resource.